**Line by line: the smallest refusal-fallback request in Rust**

Server-side refusal fallbacks are a beta feature of the Claude API: when the requested model refuses, a fallback model takes over. The Rust SDK (the `anthropic` crate, itself in beta) has no fallback middleware, so this request is the way to get the behavior on platforms that offer it. Elsewhere, the retry on the fallback model is the application's job.

```rust
use anthropic::types::beta::messages::{BetaFallbacksParam, BetaMessageParam, MessageCreateParams};

let params = MessageCreateParams::new("claude-opus-5-6", [BetaMessageParam::user("Hello")], 16000)
    .add_beta("server-side-fallback-2026-07-01")
    .fallbacks(BetaFallbacksParam::Default);
let message = client.beta().messages().create(params).await?;
```

**The import.** Three names come from one module, yet only two begin with `Beta`. `MessageCreateParams` keeps its plain name, so the path is what identifies it. A file that already imports it from `anthropic::types::messages` has to switch to the beta path for this call.

**The constructor.** Its arguments are the model ID `claude-opus-5-6`, an array of messages built with `BetaMessageParam::user`, and a `max_tokens` of 16000.

**`add_beta`.** This line attaches the beta header, and the string has to be exactly `server-side-fallback-2026-07-01`. It cannot be skipped on the grounds that the next line makes the intent obvious. Setting a beta field never adds the header, for fallbacks or for any other beta feature.

**`fallbacks`.** The field itself, set here to `BetaFallbacksParam::Default`, works as a pair with the beta name above it.

**The call.** The request is awaited on `client.beta().messages().create(params)`, where `client` was built with `Client::from_env()`.